Marco, a freelance web developer, is halfway through a Claude Code session when a colleague tells him to add the `github` plugin. He knows its name but assumes he has to quit, download something and move files into place.

He can stay where he is. A plugin is an installable bundle of components such as skills, subagents, hooks and MCP server configs, and Claude Code installs one by name from inside a session:

```
/plugin install github@claude-plugins-official
```

Nothing is installed at the first step. The command opens the plugin's details, where Marco reviews it and chooses a scope. That review matters, since a plugin runs code on his machine with his privileges. Claude Code then performs the install and prints a short summary of the result.